**The 404 code `thread_not_found` on async result delivery**

`thread_not_found` can come back, with HTTP status 404, from a continue request (any request after the first on a Claude Messages API message thread) that sends an async tool result. Having just used the thread doesn't rule it out. Certain threads never accept late results, which are results sent in a later request for an async call, and nothing except this error reveals that. Handle the code every time a late result goes out.